A company hoping to apply brand guidelines across a whole team through Claude Cowork should know that this capability is described only as coming soon. For now, per the plugin's own README, it operates at the level of the individual user. The statement applies to Tribe AI's Brand Voice plugin, found in Anthropic's anthropics/knowledge-work-plugins repository.